**Is there any exception to the Managed Agents data handling status?**

One exception exists, and it concerns zero data retention (ZDR) only: self-hosted Managed Agents under Legacy ZDR. Outside that case, an agent that mounts GitHub repositories is not eligible for ZDR. On the HIPAA side, ineligibility extends across every sub-feature of Claude Managed Agents (beta), so it includes GitHub access as well.